**Zoom sends each Chatbot API webhook exactly once, right? I'm seeing the same event twice and assume my handler has a bug.**

That assumption is mistaken. The Team Chat webhook troubleshooting guide in the partner-built Zoom plugin for Claude, found in Anthropic's knowledge-work-plugins repository, states: "Webhooks can be delivered more than once." A repeated Zoom Chatbot API event can therefore come from delivery itself. The remedy the guide gives is idempotency, meaning your handler is written so that processing the same event a second time has no additional effect. Its suggested method is to store the IDs of events you have already processed, if IDs are available, which lets you recognize a repeat delivery and skip it.